**My Claude Code mod needs a multi-line text box. Also, I read that a tree above the question dialog can hold 48 rows everywhere now, terminal included. True?**

The 48-row figure leaves out the terminal. Claude Code 2.1.301 let a tree drawn above the question dialog hold Markdown and up to 48 rows in VS Code and in the desktop and mobile apps, while the terminal keeps 12 plain rows.

For the text box, 2.1.301 added `rows` to a mod's `Input`, which gives a text field of several lines in the terminal. Enter submits the field. To start a new line, the user presses Shift+Enter or types a backslash before Enter.